**The fixes are written up. What does ops need from the report?** *Wrapping up a preserved-thinking migration on the Claude API.*

State what was set where for three items:

- **Production setting**: `"error"` or, as a stopgap, `"drop_block"`, set explicitly and with approval, once the slice shows zero new drops for the fixed causes. Never use `"error"` there while an unfixed cause remains.
- **CI replay**: one multi-turn capture per traffic class, replayed with `"error"`, so a new edit to earlier turns fails the build.
- **Alert**: fired on the first `prefix_binding_mismatch` entry per conversation, never on the count.

Finish with what is still needed: a measurement budget, an eval prerequisite, or "no changes recommended", which counts as a successful outcome.